An identifier like `SES-12` is a counter-style ID for a TestDino exploratory testing session. Someone who has only that short form does not need the session's internal ID to refer to it, because TestDino's session tools take either one. Both forms go in the same parameter, `sessionId`, as documented by the testdino-sessions skill that comes with the TestDino plugin.